Three of the 13 tools in one community plugin for Claude carry the `search_` prefix. Listed alphabetically, `search_analytics` comes first, followed by `search_discussions` and then `search_unified`. The plugin that provides them links a Gainsight Customer Community with Claude, and the Claude marketplace on claude.com lists it as Gainsight (Customer Communities).